# Logs, audit events and telemetry in the Claude apps gateway

The Claude apps gateway produces three kinds of output, and each is controlled in a different place.

*Operational logs* are tuned by two environment variables. `CLAUDE_GATEWAY_LOG_LEVEL` accepts `debug`, `info`, `warn` or `error` and defaults to `info`. The `debug` level also records the claim names found in every id_token, which is useful when `groups_claim` seems to point at the wrong claim. `CLAUDE_GATEWAY_LOG_FORMAT=json` turns each operational line into a JSON object carrying severity, time, and message.

```bash
CLAUDE_GATEWAY_LOG_LEVEL=debug CLAUDE_GATEWAY_LOG_FORMAT=json \
  claude gateway --config gateway.yaml
```

The command itself, `claude gateway --config gateway.yaml`, is how the gateway is started. Most deployments can build that file from Anthropic's complete example, which sets the core blocks and keeps `access_control`, `limits`, `timeouts` and `rate_limits` at their defaults. Operators copy it, remove the parts they don't need, and supply their own values.

*Audit events* are independent of verbosity. Setting the level to `error` quiets the operational log, but the gateway emits audit events regardless.

*Telemetry* is OTLP data that the gateway forwards to your observability stack. It is configured in the YAML file: the optional `telemetry.forward_to` key is a list, and each destination has a `url` and `headers`.

```yaml
telemetry:
  forward_to:
    - url: https://otel.internal.example.com:4318
      headers:
        Authorization: Bearer ${OTEL_TOKEN}
```

The gateway doesn't buffer, retry, or store telemetry. An export that fails to reach a destination is dropped with a logged warning, while the exporting client still receives a success response.